Linked workspace reuse is an option during customer bucket setup for Anthropic's Enterprise Frontier Safeguards (EFS). It applies to a platform, meaning an organization that provides EFS to its own customers, and it lets that platform reuse a linked workspace. The option belongs to the same area as bucket lookup, which finds buckets, and review of the setup files.